feature-dev is a Claude Code plugin containing a multi-agent workflow that Anthropic said, in its October 9, 2025 plugins announcement, it uses to develop Claude Code. Anthropic suggested trying it as a way to see plugins in action. Installation takes two commands, the first adding a plugin marketplace (a curated collection of plugins) and the second installing the plugin:

```
/plugin marketplace add anthropics/claude-code
/plugin install feature-dev
```